After a merger, Bongani Qureshi manages two groups of account executives. One works in Gmail, Google Calendar and Slack; the other uses Outlook and Teams. He wants both groups to get mail, scheduling and messaging into Anthropic's sales plugin.

The plugin, part of the knowledge-work-plugins repository, includes servers for both setups:

- Email (`~~email`): Gmail and Microsoft 365 (Outlook)
- Calendar (`~~calendar`): Google Calendar, Calendly and Microsoft 365 (Outlook)
- Chat (`~~chat`): Slack and Microsoft 365 (Teams)

The tokens in parentheses are the category placeholders shared across plugins in that repository. The Microsoft group has one extra step: the Microsoft 365 connector needs organization-level setup, so an admin has to enable it in Claude before those reps can sign in. Gmail and Google Calendar are connected in Claude's connector settings, since `.mcp.json` lists them without a URL.